**Why must I register my own CA on a Claude Platform MCP tunnel? Can't the tunnel provider handle certificates?**

Your CA is what makes inner TLS work. In MCP tunnels (research preview), inner TLS is a second TLS handshake between Anthropic's back end and your proxy, the routing container in your network. It is carried inside the tunnel's WebSocket stream, which is itself plaintext.

During that handshake the proxy presents a server certificate signed by the CA you registered on the tunnel. Only you hold the private key, and for that reason the transport provider cannot read request or response payloads.

Registration can be automated: with programmatic access, the setup component generates the CA and certificate locally and registers the CA.